At an online furniture retailer, a nightly script writes Claude's instructions for the support team's Slack channels through the Claude Tag API (beta, Claude Enterprise organizations only). Every few days, someone rewrites those instructions by hand. The developer's workaround is a pinned message asking colleagues to open a pull request instead, and it is widely ignored.

Both reasons for using Claude Tag read-only mode are present here. One is wanting changes to Claude's settings to go through the pipeline, meaning the scripts or Terraform configuration that call the API. The other is finding that people's changes undo what the pipeline set.

Read-only mode is an organization setting that makes claude.ai and Slack refuse most such manual changes, including edits to instructions. An organization owner enables it in claude.ai under the label **API / Terraform read-only mode**.